Before a career fair, Nadia scrubs every trace of AI from her story. The history student has spent a year learning to work carefully with Claude on research and brainstorming, but she assumes that recruiters would count it against her.

Claude Academy's AI Fluency for Students course takes a different view in the "AI in career planning" lesson. AI Fluency, the competence in working with AI that the course teaches, is itself becoming a valuable career skill. The lesson lists it as something to develop and to showcase.

So Nadia has reason to highlight this ability and to keep building it. The same lesson attaches a caution: employers can immediately recognize generic AI-generated application materials, and all representations of yourself should remain authentic. She should describe how she actually works with AI, in her own voice, and avoid submitting a generic machine-written account of it.